What users actually did can differ from what they said they do, so behaviors form their own category when Claude processes an interview, survey or other piece of research. The remaining five categories are key observations, verbatim quotes, pain points such as frustrations, workarounds and unmet needs, positive signals, and context covering user segment, use case and experience level. This six-item extraction list is step 2 of the synthesize-research skill in the product-management plugin from anthropics/knowledge-work-plugins.